# A short glossary for Safety Cases API responses

The terms below come up when an organization answers Anthropic through the Safety Cases API, a beta part of the Compliance API.

**Safety Case.** A case that Anthropic sends to an organization, listing flagged messages for the organization's team to investigate.

**Respond request.** The single call that reports the team's findings. It has three fields, and each follows a different rule: `determination` is always required, `policy_categories` is required only alongside a `violation`, and `verdicts` is optional.

**`determination` (top level).** The judgment on the Safety Case as a whole, either `violation` or `no_violation`.

**`policy_categories`.** A list of the categories that the team confirmed. The name is plural, unlike the per-message field below.

**`verdicts`.** A list for judging messages one at a time. Every entry carries an `item_id` that identifies the message, a `determination` of its own, and a `policy_category`.

**`policy_category`.** The singular field inside a verdict. It holds one category or `null`, and it must be `null` whenever that verdict's `determination` is `no_violation`.

**First response.** The response that Anthropic counts. It can arrive through the API or as a file, and whichever comes first is the one that stands.

**`case_closed`.** The value of `error.details.error_code` in the 400 error that comes back when a valid response, different from the one already counted, reaches a closed Safety Case.

**Beta.** The status of the Safety Cases API for the Messages API on all models. The same status holds on all three platforms that offer it: the Claude API, Claude Platform on AWS, and Claude Models on Google Cloud (Anthropic managed).